**`organization_ids` with a parent key and project reports**

The `organization_ids` parameter of Claude Platform's Usage and Cost Analytics API lets a parent organization's key leave an organization out of a request: list only the ones to read. This matters for project reports (beta header `analytics-usage-cost-2026-08-24`). Grouping by `claude_project_id` or filtering by `claude_project_ids` with a parent key works only if every organization read has access to project tags, and returns `400` otherwise.

| Interface | Name |
| --- | --- |
| curl | `organization_ids[]` |
| Java | `organizationIds` |
| PHP | `organizationIDs` |
| C# | `OrganizationIds` |
| Go | `OrganizationIDs` |